Connecting a wallet raises the question of whether the assistant could spend money unprompted. With Shop Pay, Shopify's wallet, the answer is no: approval is requested purchase by purchase. Even a repeat order such as "Order more shipping labels, same as last time" comes back to the user for approval. Asking first in this way is how Claude Duet is designed to behave in its research preview, which is open to US users on Pro and Max plans.